**Sorting a laundromat agent's calls into two piles**

A laundromat chain's developer prints every Claude API call made by scripts in a `limited` cloud sandbox on Claude Managed Agents (beta, header `managed-agents-2026-04-01`). She hopes that replacing a contractor's key with the chain's own will fix all of them.

It fixes only some, because failing calls form two groups. One group, such as creating agents or sending session events, fails no matter which organization owns the key, so those calls must move out of the sandbox. The second group, such as file uploads or reading agents, fails only with a key from an organization other than the session's.

A few errors apply already, and most of the others reach sandboxes in stages from December 14, 2026. A call missing from both groups is not guaranteed to work, since the published lists don't cover every call that the API rejects.